**Briefing: what Beautiful.ai MCP creates, how decks leave the chat, and who writes its knowledge base**

*What it is.* The Claude marketplace carries a listing named Beautiful.ai MCP, with the tagline "Build and edit presentations". It is the Beautiful.ai connector for the Beautiful.ai plugin, and it works with the user in the chat to build presentations and to edit them.

*Ways out of the chat.* A presentation made with the connector has three kinds of destination. Export produces a file, and the two formats named are PDF and PowerPoint. Sharing is the second option. The third is opening the presentation in the editor.

*Tools for creating and exporting.* Six of the connector's tools belong here. Two are named for the content itself, `create_presentation` and `create_slide`. Two are named for links, `create_public_link` and `create_password_protected_link`. The remaining pair is `create_upload_url` and `export_presentation`, the latter being the only tool in the listing whose name starts with `export_`.

*Shared knowledge base.* The connector has a shared knowledge base, and the listing makes a specific claim about its authorship. It says that only Beautiful.ai staff admins write the knowledge base, and it adds that the content is "curated by our team." Among the connector's tools is one called `list_shared_knowledge_notes`.